**Who writes which half of a tool exchange**

A tool exchange on the Claude Messages API has two authors. Claude writes the request, for instance a call to run the tests of a package named `api`. The application does the work and writes the answer, such as a summary of passed and failed tests. Each half has its own block type. Claude's call arrives in a `tool_use` block, which the application reads. The answer travels in a `tool_result` block, which the application is responsible for formatting.